**The `tools` entry for `computer_toolset_20260801`**

The `computer_toolset_20260801` entry in the `tools` array of a Claude API request replaces the entry of an earlier computer use version. Set `type` to the new value and delete `name`, `display_width_px`, `display_height_px`, `display_number` and `enable_zoom`, since the toolset rejects each of these fields. An earlier entry, sent with the `computer-use-2025-11-24` beta header, looks like this:

```json
{
  "type": "computer_20251124",
  "name": "computer",
  "display_width_px": 1024,
  "display_height_px": 768,
  "display_number": 1
}
```

The migrated entry, with zoom left at its enabled default, is:

```json
{"type": "computer_toolset_20260801"}
```